Dana runs IT at a marketing agency. Leadership has approved letting Claude work in the browser, and she now has to get the tool onto people's machines. The designers are happy to install software themselves, while the account managers expect it to simply appear.

Claude in Chrome, the extension that lets Claude read, click, and navigate websites, reaches users in two ways once it is enabled for a Team or Enterprise organization.

With self-service, users install the extension themselves from the Chrome Web Store. With managed deployment, admins use their existing Chrome management tools, meaning the Google Workspace admin console or MDM (mobile device management), to deploy the extension to specific users or groups.

Dana can point the designers to the Chrome Web Store and push the extension to the account managers' group. Enabling comes first, through the **Enable for your team** toggle in Organization settings > Claude in Chrome.